**Why a late answer to a tool call had no effect**

Your client sends a result and the agent never uses it. In Claude Managed Agents with async tools, one explanation is that the call already had an error result written by the server, after which any answer is ignored. Perhaps you removed the waiting call's tool from the primary thread's agent, which closes the call while its script goes on. Perhaps the script was ended, by the agent or by a `user.interrupt` that ends every script on the threads it reaches. For custom tools, the trace is a `user.custom_tool_result` that your code never sent.